**Does anything I publish on my own server end up inside the grant that Claude Managed Agents sends me?**

One claim does: `aud`. In a workload authorization grant (beta, available by request), the JWT that Anthropic sends your token endpoint, every other listed claim is set by Anthropic or by the customer, while `aud` takes its value from your metadata. It's an array that contains only your authorization server's issuer URL, written exactly as it appears in that metadata:

```json
{
  "aud": ["https://auth.example.com"]
}
```

Keep this URL distinct from `iss`, which holds the customer issuer, an Anthropic URL. During verification, check that `aud` is exactly your server's issuer, either as a string or as the only item in an array.